DataHub's MCP server does more than read metadata. According to the DataHub plugin's listing in the Claude marketplace, it can apply tags, glossary terms, owners and descriptions at scale. Its metadata-editing tools include:

```
add_tags
add_terms
add_owners
add_related_terms
add_structured_properties
remove_domains
```

Five of these six names begin with `add_`, and one begins with `remove_`.